**One codebase, mixed Claude 1 and Instant calls**

Imagine an old service that sent some Claude API jobs to `claude-1.3` and others to `claude-instant-1.2`. Both models were retired on November 6, 2024, so neither call works. The update needs only one target, because Anthropic recommends the same model for every Claude 1 ID (`claude-1.0` to `claude-1.3`) and every Claude Instant ID (`claude-instant-1.0` to `claude-instant-1.2`): `claude-haiku-4-5-20251001`. Testing the application with the new model helps measure how it performs on those jobs.